**`pattern`, `query` and `limit` in tool search calls**

`pattern`, `query` and `limit` are the keys that can appear in the `input` of a `server_tool_use` block, which records Claude's call to the Claude API's tool search tool (Claude 4.5 and later models). The regex variant puts the search in `pattern`, and the BM25 variant puts it in `query`. The optional `limit` is an integer from 1 to 10,000 that caps the number of matching tools returned, with a default of 5.

```json
{
  "type": "server_tool_use",
  "id": "srvtoolu_01ABC123",
  "name": "tool_search_tool_regex",
  "input": { "pattern": "weather", "limit": 10 }
}
```